**The Sessions tag of the Zoom Events API**

Sessions, with 15 operations, is the largest tag in the Zoom Events API inventory kept by the partner-built Zoom plugin for Claude. Five of those operations handle the session itself. The collection path accepts GET to list sessions and POST to create one, while the path with a `{sessionId}` accepts GET, PATCH and DELETE to read, update and delete that session.

```
GET    /zoom_events/events/{eventId}/sessions              getEventSessionList
POST   /zoom_events/events/{eventId}/sessions              createEventSession
GET    /zoom_events/events/{eventId}/sessions/{sessionId}  getEventSessionInfo
PATCH  /zoom_events/events/{eventId}/sessions/{sessionId}  updateEventSession
DELETE /zoom_events/events/{eventId}/sessions/{sessionId}  deleteEventSession
```